A developer building an internal audit tool filters a list of sessions down to one employee and finds fewer results than expected. That employee had mentioned Claude in Slack several times that week, yet none of those sessions appear.

The gap comes from ownership. In the Compliance API, Claude Tag sessions started by a mention belong to Claude's agent rather than to a person. A session list filtered with this parameter therefore leaves them out:

```
user_ids[]
```

Filtering by the employee's ID does not match a session that is owned by the agent, even when that employee wrote the mention. To avoid missing mention-started sessions, the developer should not rely on a `user_ids[]` filter to find them.

Compliance API access to Claude Tag session transcripts from Slack was announced on November 3, 2026, in beta for Claude Enterprise organizations.